Buffered events keep arriving on a Claude Managed Agents stream, yet the preview events `event_start` and `event_delta` never show up. One cause is that the turn never reached the thread being streamed. The other is a missing opt-in on this particular connection: enabling previews on another connection to the same session doesn't carry over. In the Managed Agents beta, the opt-in is the `event_deltas[]` query parameter, applied per connection, and in the Python SDK it is passed when opening the stream:

```python
with client.beta.sessions.events.stream(
    session.id, event_deltas=["agent.message"]
) as stream:
    for event in stream:
        print(event.type)
```